**Q: Am I right that CircleCI picked Claude for its Chunk agent mostly because of the developer tooling?**

Yes. When CircleCI selected Claude to power Chunk, its autonomous CI/CD maintenance agent, the deciding factor was the developer experience of the Claude Agent SDK, a collection of tools for building agents on top of Claude Code. The SDK offered a clean, well-documented interface that made building fast. MCP integration also allowed the team to connect to existing development tools without coordination overhead. Two further judgments came from CircleCI's team: it found that Claude's security posture met its enterprise requirements, and it rated Claude the strongest general-purpose model available.